Ibrahim supervises a warehouse systems desk and asks Claude in Slack to alert the night-shift team about a scanner outage. The team isn't alerted. Claude answers with guidance about getting the app approved again, and Ibrahim wonders whether he phrased the request badly.

His phrasing is fine. In Claude Tag, where users tag Claude in from Slack, mentioning a user group (a named set of people, such as a shift or an on-call rotation) needs a particular Slack permission. If Claude replies with re-approval guidance instead of mentioning the group, the workspace's Claude app predates that permission. The remedy sits with a Slack admin, who has to re-approve the Claude app. Ibrahim should ask his Slack admin to do that and point them to the information on Slack app permissions.